**What should our onboarding call cover before a new client clicks the "Link your Claude organization" button?**

Ask how their teams use Claude organizations. In Linked billing, in beta on the Claude API, the customer picks the organization while approving your app; you don't pick it for them. Within one app, an organization can link to only one of your user profiles (your records that stand for customers), so settle which profile stands for which organization before your first customer links. Shared organization means one profile; separate organizations mean one profile each.

If the person selects an organization that another of your profiles already links to, the approval is refused with `user_profile_already_linked`.